**Q: I always struggle with what to give up in a negotiation. Does the Legal plugin say which contract points are reasonable to let go?**

The `/review-contract` skill in Anthropic's knowledge-work-plugins repository groups them as Tier 3, "Nice-to-Haves (Concession Candidates)," in its Negotiation Priority Framework. These issues improve your position but can be conceded strategically. Four are listed: preferred governing law, notice period preferences, minor definitional improvements, and insurance certificate requirements. Governing law comes with a condition, since it is a concession candidate only if the alternative jurisdiction is acceptable. The skill recommends using Tier 3 concessions as trades to secure Tier 2 (Should-Have) wins. Check the choices with qualified legal counsel, as the plugin does not provide legal advice.